**Voyage AI's TypeScript client and Atlas model API keys**

Voyage AI's official TypeScript client can work with a model API key created in MongoDB Atlas, provided one setting is made: its `environment` option must be `https://ai.mongodb.com/v1`. A model API key is the Atlas credential for Voyage AI models, the third-party embedding models covered in Claude Platform's embeddings guide. One exception concerns the host: Atlas keys scoped to a geography use that geography's endpoint instead of `ai.mongodb.com`. The MongoDB documentation describes the setting under "TypeScript client".